**Refactoring note: one Python helper for the three Claude Platform OAuth `POST` endpoints**

Our service repeated its authentication code for each call to `auth.claude.com`. In Claude Platform OAuth (beta), the pushed authorization request (PAR), token and revocation endpoints share the `/v1/oauth/` prefix and the same client authentication rules, so one function now serves all three.

```python
import requests

BASE = "https://auth.claude.com/v1/oauth/"

def oauth_post(path, params, client_id, assertion=None, secret=None):
    assert path in ("par", "token", "revoke")
    body = {**params, "client_id": client_id}
    if assertion is not None:
        body["client_assertion_type"] = (
            "urn:ietf:params:oauth:client-assertion-type:jwt-bearer"
        )
        body["client_assertion"] = assertion
    else:
        body["client_secret"] = secret
    return requests.post(
        BASE + path,
        data=body,
        headers={"Content-Type": "application/x-www-form-urlencoded"},
    )
```

The helper encodes these rules:

1. `client_id` is set before the branch. A client assertion, the JWT from our identity provider, doesn't make it optional.
2. The branches are alternatives. A confidential client with a client secret sends `client_secret` where `client_assertion_type` and `client_assertion` would otherwise go.
3. Credentials stay in the body. `auth.claude.com` rejects them in a URL query string, so the call passes no query parameters.
4. No HTTP Basic `Authorization` header is sent. `auth.claude.com` takes no credentials from that header, and the PAR endpoint can refuse a request carrying one.
5. The body is form-encoded and labeled as such. JSON is equally acceptable, provided that `Content-Type` changes with it.

The approval page is outside the helper's scope. It is `https://auth.claude.com/oauth/authorize`, it has no `/v1` segment, and the person's browser visits it.